A release engineer copies her team's sandbox settings from a MacBook to a Linux build server. On the Mac the formatter could edit source files through the entry `src/**/*.ts`; on the server it cannot write them.

Anthropic Sandbox Runtime (srt) uses bubblewrap on Linux, and bubblewrap binds concrete paths, so glob support is narrower than on macOS. `allowWrite` and `denyWrite` take literal paths there. A trailing `/**` is dropped, so `src/**` means `src`. Any other glob pattern in those two lists is skipped, unless the entry is also the name of a path that exists, in which case that path is what gets applied. Her entry was skipped, and writes are denied by default. She names the directory:

```json
{
  "filesystem": {
    "allowWrite": ["src/"]
  }
}
```

She also checks `denyWrite` for wildcards, because the same skipping applies to that list.